**`MantleClient`, `Bedrock\Client` and `Aws\Client`**

`Anthropic\Bedrock\MantleClient`, `Anthropic\Bedrock\Client` and `Anthropic\Aws\Client` are the three classes in the Anthropic PHP SDK that reach Claude through AWS. Each one covers a single offering:

| Class | Offering | Status |
|---|---|---|
| `Anthropic\Bedrock\MantleClient` | Amazon Bedrock (`bedrock-mantle`) | |
| `Anthropic\Bedrock\Client` | Amazon Bedrock (`bedrock-runtime`) | |
| `Anthropic\Aws\Client` | Claude Platform on AWS | Beta |

Two of them share the short name `Client`, so the namespace is what tells the `bedrock-runtime` class apart from the Claude Platform on AWS class.